Every morning Hannah, a freelance web developer, opens Claude Code and pastes "keep answers short" into her first prompt. She wants the preference to stick for this client's project.

An output style does that: it sets Claude's role, tone, and response format for every response in a session, and the built-in Concise style shortens replies. Claude Code offers three ways to pick one. Hannah can run the `/output-style` command, use a menu, or edit a settings file. There are two menus: the terminal one, reached through `/config`, and the one in the VS Code extension, which requires Claude Code v2.1.257 or later.

The command and both menus write her choice to the same place, `.claude/settings.local.json`, at the local project level. If she later wonders where the selection was recorded, that is the file to open.